Porting a Claude project to Ruby raises the question of which pieces carry over. Access to the Claude API does, since the Anthropic Ruby SDK supports it. A helper for tool use exists as well, with beta status, and it is called on a client object as `client.beta.messages.tool_runner()`. The piece that does not carry over for now is the Agent SDK, which has no Ruby version yet.